A graduate student maintains the data-processing code for her lab. The repository has tests and an automated build, yet nobody can say how much of the code those tests exercise, and no such figure reaches the lab's Codacy account.

The `setup-coverage` skill in the Codacy plugin for Claude Code fills this gap. It sets up test coverage reporting in a repository and configures the upload to Codacy. Test coverage is the measure of how much code the tests run. The skill works in two stages. First it detects testing frameworks, CI/CD pipelines (the automated build and deployment steps), and coverage gaps. Then it adds the missing pieces needed to generate and upload coverage. For her, detection would concern the tests and build she already has, and the additions would supply what is absent. She asks Claude Code to set up coverage reporting for Codacy.